Claude Tag settings managed by the Claude Tag API (beta, Claude Enterprise organizations only) react differently to manual edits while read-only mode is on. The rules cover channels, group direct messages, workspaces, and the Slack defaults (Claude Tag's **Slack** page in claude.ai).

- `enabled` (whether Claude is on) and `guest_policy` (guest policy): refused, with no exception.
- `instructions` and `model`: refused, unless the edit is made in Slack on a group direct message.
- `environment_id` (environment): refused, except to start or stop using a self-hosted runner pool.
- `reply_mode` (reply mode): allowed.